**My bot answers questions about a library that shipped big changes in July 2025. Will Claude Opus 4.5 know them well, and would a current model do better on dates?**

July 2025 falls between the two cutoffs of Claude Opus 4.5. Its training data cutoff is August 2025, but its reliable knowledge cutoff is May 2025. The reliable cutoff is the date through which a model's knowledge is most extensive and reliable, so those July changes lie past that point for Opus 4.5.

Current models have later reliable cutoffs. Claude Fable 5.2 and Claude Haiku 5.5 reach June 2026, while Claude Opus 5.6 and Claude Sonnet 5.6 reach October 2026. Claude Opus 5.6 is also the recommended replacement for the deprecated Opus 4.5.